Picture a user turn that appends 30 separate image and text blocks to a cached conversation on the Claude API. The earlier prefix is unchanged, yet the following request does not reuse its cache entry, and nothing flags the failure. Long chains of tool calls made one after another can produce the same result. The cause is the 20-block lookback window: each `cache_control` breakpoint walks back no more than 20 positions when looking for a prior prompt cache entry.